**`LockBits`, `InvokeRequired` and the Dispatcher**

`LockBits` is 100x faster than `SetPixel` for image manipulation, according to the Zoom plugin's `video-sdk/windows` skill, which lists it among its C++/CLI patterns for wrapping native libraries for .NET. The same list covers thread marshaling, meaning moving work onto the right thread, and names a different mechanism for each UI framework: `InvokeRequired` in WinForms and the Dispatcher in WPF.